The design for Lucía's veterinary consultation app on Windows shows a bottom toolbar: camera on and off, a camera picker, a mute button, and menus of microphones and speakers. She needs the call behind each control.

In the Zoom Video SDK for Windows, two helpers cover the whole toolbar. Helpers are singletons reached from the root SDK object. Camera features go through `sdk->getVideoHelper()`, and audio features go through `sdk->getAudioHelper()`.

```cpp
sdk->getVideoHelper()->startVideo();
sdk->getVideoHelper()->stopVideo();
sdk->getVideoHelper()->switchCamera(deviceId);
sdk->getVideoHelper()->getCameraList();

sdk->getAudioHelper()->startAudio();
sdk->getAudioHelper()->muteAudio(user);
sdk->getAudioHelper()->unmuteAudio(user);
sdk->getAudioHelper()->getMicList();
sdk->getAudioHelper()->getSpeakerList();
```

These paths appear in the Zoom plugin's singleton hierarchy guide in anthropics/knowledge-work-plugins. Lucía fills her three device menus from the list calls, passes a device ID when switching cameras, and passes a user when muting or unmuting.